`GONOSUMDB` is the Go setting for a specific case in a Claude Managed Agents (beta) sandbox with `limited` networking: a module from outside the well-known public hosts whose version `proxy.golang.org` has already cached. Only the checksum lookup fails then. Skip adding the host to `allowed_hosts`, skip `GOPRIVATE`, and have the agent run the following for a host you trust:

```bash
go env -w GONOSUMDB=go.example.com
```

If both settings are in use, list every `GOPRIVATE` host in `GONOSUMDB` too.